The owner of a plumbing firm keeps his books in MYOB and asks whether his overdue reminders can go out straight from there.

They can't, according to the invoice-chase skill in Anthropic's Small Business plugin. The skill describes MYOB as read-only, with three financial years of history. What MYOB provides is per-customer outstanding balances with at-risk flags, plus standard payment terms, which shows the plumber who owes him and how much. MYOB cannot send a reminder, however. The skill therefore routes every MYOB-sourced reminder in one of two ways. With a mail connector (Gmail or Microsoft 365), the reminder is queued as a draft in his mailbox. Without one, it comes back to him as copy, formatted to paste.